An agency lead named Priyanka is writing an onboarding sheet for two new developers who will work on clients' StoreConnect shops with Claude. She wants an inventory of what the team's plugin offers, sorted by kind, with the exact names.

The Claude marketplace listing for StoreConnect Agent Skills shows six skills: `storeconnect-apex-integration`, `storeconnect-components`, `storeconnect-controllers`, `storeconnect-debug-performance`, `storeconnect-forms` and `storeconnect-liquid`. Each covers one area of StoreConnect know-how.

It shows three commands, written with a leading slash: `/sc-auth` signs in to a store, `/sc-publish` publishes a staged change, and `/sc-theme-review` audits a theme path, template or page URL.

Five specialist agents complete the list: `sc-pos-developer`, `sc-salesforce-manager`, `sc-store-designer`, `sc-theme-developer` and `sc-theme-reviewer`. A naming pattern helps the newcomers, since these skills start with `storeconnect-`, the commands with `/sc-` and the agents with `sc-`.